**I'm writing a nightly report that only looks at our Claude Tag host rules and never edits them. Do I have to give it write access?**

No. Reading a Claude Tag Bundle's domain entries, the rules that allow or block Claude's requests to hosts, takes the `read:claude_tag` scope. The `write:claude_tag` scope is what a key needs to make changes, so add it only if the job later starts changing entries.

The key is an Enterprise Admin API key, placed in the `ANTHROPIC_API_KEY` environment variable. Scopes aren't the whole setup: they come in addition to the general Claude Tag API prerequisites, so meet those too. The API is in beta (header `experimental-claude-tag-2026-10-21`) and limited to Claude Enterprise organizations.